**sandbox-runtime: network restrictions**

sandbox-runtime, Anthropic's OS-level isolation tool for Claude Code and Agent SDK agents, runs commands in their own network namespace on Linux and under a Seatbelt profile on macOS. Their traffic is routed through a built-in proxy that allows the domains you configure, and any connection to an outside host that skips the proxy fails. One risk remains with allowed domains: when the agent holds permissive credentials for one of them, make sure it can't use that domain to trigger other network requests or to exfiltrate data.